An engineering manager building a dashboard of routed Zoom questions notices that the certainty column only ever shows four values. She asks how the number is computed.

In the example router for the `zoom-general` skill, from the partner-built Zoom plugin in Anthropic's knowledge-work-plugins repository, confidence depends only on how many signals are true. A signal is a boolean flag set when the query contains a topic keyword.

```ts
function confidenceFromSignals(s: Signals): number {
  const hits = Object.values(s).filter(Boolean).length;
  if (hits >= 4) return 0.9;
  if (hits >= 2) return 0.78;
  if (hits === 1) return 0.65;
  return 0.5;
}
```

Four or more true signals give 0.9, two or three give 0.78, exactly one gives 0.65, and none gives 0.5. The count is of signals, not keywords: "pkce token refresh" sets only `oauth` and scores 0.65, while "component view" sets two meeting signals and scores 0.78.